The Orla connector for Claude, which opens books kept in the Orla bookkeeping service, includes `orla_net_worth`, `orla_split_balances` and `orla_whoami` among its 18 tools. It also has a group of five risk tools, whose names all start with `orla_risk_`:

```
orla_risk_alerts
orla_risk_case
orla_risk_check
orla_risk_counterparties
orla_risk_trace
```

All eight of these names appear in the tool list on Orla's page in the Claude marketplace.